`user_id` and `workspace_role` are the two values to read from each item that `client.organization.workspaces.members.list` returns. The first identifies a user with access to the workspace, and the second gives that user's level of access there. This Claude Admin API method in the Python SDK takes the `wrkspc_...` ID as its first argument. Its `limit` sets the page size only, because iterating fetches more pages as needed.

```python
client = anthropic.Anthropic()

members = client.organization.workspaces.members.list(
    "wrkspc_01JwQvzr7rXLA5AGx3HKfFUJ", limit=10
)

for member in members:
    print(f"{member.user_id}: {member.workspace_role}")
```